On the Claude API, the opt-in for per-message effort (a beta way to change effort mid-conversation using a `role: "system"` message) travels as the beta header `mid-conversation-output-config-2026-07-01`. The Amazon Bedrock InvokeModel API, listed as `bedrock-runtime`, takes the same string in a different place. It goes inside the request body, as an element of the `anthropic_beta` array:

```json
"anthropic_beta": ["mid-conversation-output-config-2026-07-01"]
```